**`user_define_outcome.description`**

`items.initial_events.user_define_outcome.description` is a read-only String in the `anthropic_beta_deployments` data source, part of the Anthropic Terraform provider. It states what the agent should produce, which makes it the task specification. The value belongs to the `user_define_outcome` event, one of the initial events that a deployment sends to each session immediately after the session is created.

```text
items.initial_events.user_define_outcome.description  (String)
```